**Retrieving a skill version with a Foundry resource and key**

A developer who has a Foundry resource name and a Foundry API key can fetch a skill version by using the resource name as the subdomain and passing the key in `api-key`:

```bash
curl https://$ANTHROPIC_FOUNDRY_RESOURCE.services.ai.azure.com/anthropic/v1/skills/$SKILL_ID/versions/$VERSION \
    -H 'anthropic-version: 2026-10-21' \
    -H "api-key: $ANTHROPIC_FOUNDRY_API_KEY"
```

The `/anthropic` segment sits between the host and the skills path. This command is the Microsoft Foundry form of Get Skill Version, an endpoint in Claude's beta Skills API.